**Worked example: looking into errors with Grafana (self-hosted)**

An engineer has installed the Grafana (self-hosted) plugin, which links Claude Code to a live Grafana instance through the official Grafana MCP server, the component that adds 40+ tools for AI-assisted observability workflows. The Grafana URL and service account token are already configured, and Docker, which the plugin requires, is in place. Each prompt below is one of the examples in the plugin's Claude marketplace listing.

The engineer begins with "List all active incidents and their current status". Incidents is the matching tool category, and it covers incident creation and activity tracking. OnCall tools, with their schedule and shift visibility, sit alongside it.

Next comes "Show me all dashboards related to API latency". Dashboards tools search, summarize and patch dashboards. Datasources tools could list and retrieve datasources, and Navigation tools provide deep linking.

For numbers, the prompt is "Query Prometheus for the p99 request duration over the last hour", which fits the Prometheus tools for query execution and metric exploration. For logs, "Search Loki logs for errors in the auth service" fits the Loki tools for log and metric analysis.

Those four requests only read, and the Viewer role provides read access. The fifth is different: "Create an alert rule for when error rate exceeds 5%" falls under Alerting, which manages rules and contact points. Creating a rule is a write operation, and write operations are enabled by the Editor role. Adding an annotation is likewise a write, handled by the Annotations tools, which cover CRUD (create, read, update, delete) and tag management.